Correct AWS region and workspace values can still lose to another credential in the Anthropic CLI (`ant`; Claude Platform on AWS needs 1.42.0 or later). Clear everything that ranks higher:

- Unset `ANTHROPIC_API_KEY`, `ANTHROPIC_AUTH_TOKEN` and `ANTHROPIC_PROFILE`.
- Don't pass `--profile`.
- Set no federation variables.
- Set none of `ANTHROPIC_GOOGLE_CLOUD_PROJECT`, `ANTHROPIC_GOOGLE_CLOUD_WORKSPACE_ID` or `ANTHROPIC_GOOGLE_CLOUD_LOCATION`.

One leftover item is enough to outrank AWS. The command that confirms AWS became the active credential is `ant auth status`.